# Troubleshooting: an MCP App is missing, blank, or shows an error in Claude Desktop on 3P

MCP Apps are interactive widgets that some connectors return in place of a text result.

**An error appears where the widget should be.** Check `disableNonessentialServices`. A value of `true` blocks `*.claudemcpcontent.com`, where widgets load in a sandboxed iframe. Unset the key or make it `false`, and confirm that your perimeter firewall allows the widget hosts in Anthropic's firewall rules.

**A remote managed server's widget lacks its map or video player.** Public websites inside such a widget need Claude Desktop 20.10192.0 or later. The widget must name the site's host in full, and `allowedEgressHosts` must cover that host with an entry that isn't an object. With the key unset, no websites appear, and the feature doesn't work in a HIPAA-ready organization on the Enterprise Admin Console. Any host you add also becomes reachable by Claude's shell commands and Web Fetch.

**A Code session shows no widget from a server that Claude Code connects itself.** These widgets require Claude Desktop 19.9903.0 or later and a session on the device or in WSL, and they use a frame that the app serves instead of `*.claudemcpcontent.com`. Sessions on an SSH host don't show them, and neither does a HIPAA-ready organization managed from the console. If `disableNonessentialServices` is `true`, you get the plain tool result.

**That Code session widget stays blank.** It can load only from public websites that it names and that `allowedEgressHosts` allows. When the key is unset, it loads from no website wherever the unset key turns on the sandbox. A device with only the local configuration file behaves differently: there, it loads from every public website that it names.